**Decision guide: does `@anthropic-ai/bedrock-sdk` fit this TypeScript or JavaScript project?**

**Which endpoint will the project call?** Requests that should reach the Claude API via AWS Bedrock call for the Anthropic SDK for AWS Bedrock, `@anthropic-ai/bedrock-sdk`. A project that talks to the direct Claude API at api.anthropic.com should use `@anthropic-ai/sdk` instead.

**Which TypeScript version does it compile with?** The Bedrock library supports TypeScript 4.5 and above.

**Where will the code run?**

| Runtime | Supported by the Bedrock library |
|---|---|
| Node.js | 18 LTS or later, non-EOL versions (those that have not reached end of life) |
| Deno | v1.28.0 or higher |
| Bun | 1.0 or later |
| Cloudflare Workers | Yes |
| Vercel Edge Runtime | Yes |
| Nitro | v2.6 or greater |
| Jest | 28 or greater with the `"node"` environment; `"jsdom"` is not supported at this time |
| React Native | Not supported at this time |

**Is the runtime Deno?** The import then uses an npm specifier, meaning the package name is prefixed with `npm:`:

```js
import { AnthropicBedrock } from "npm:@anthropic-ai/bedrock-sdk";
```

**Is the runtime missing or unsupported?** A team building a React Native app, or targeting an environment absent from the table, is outside the supported list. Anyone interested in another runtime environment can open an issue on GitHub or upvote an existing one.